**`curl -G` with `-d` for `starting_at`**

`curl -G` combined with `-d` is how the example request passes the query parameter `starting_at` to `/v1/organizations/analytics/usage_report`, a GET endpoint of the Claude API that reports token usage for Claude Enterprise organizations:

```bash
curl -G https://api.anthropic.com/v1/organizations/analytics/usage_report \
    -H 'anthropic-version: 2026-10-21' \
    -H "Authorization: Bearer $ANTHROPIC_API_KEY" \
    -d 'starting_at=2026-09-01T00:00:00Z'
```

`starting_at` marks the inclusive start of the range and is written as a timezone-aware RFC 3339 timestamp, here `2026-09-01T00:00:00Z`. The key needs the `read:analytics` scope. This report is legacy, so new integrations belong on `GET /v1/organizations/analytics/usage`.